# Case Study: A Publisher That Uses Only Enterprise Data Controls

A publishing company on Claude Platform plans to use Enterprise Data Controls without Enterprise Frontier Safeguards (EFS). On Claude Platform, the application for EFS, which is in beta, also covers Enterprise Data Controls, so the publisher applied once and was approved.

Before opening setup, its platform lead wrote down three decisions.

| Decision | The publisher's answer |
| --- | --- |
| Accept the terms? | Yes. Enterprise Data Controls requires the EFS terms, just as EFS does. |
| How is each organization used? | **Internal use** for both, based on real use and the EFS setup guide's definitions of internal use and customer use. |
| Which organizations to link or create? | Link two existing organizations and create none. |

The terms could have been skipped if the publisher had wanted only the data retention exemption. That exemption lets an eligible **Internal use** organization that already has Legacy zero data retention use supported Covered Models, the models that require data retention, under it. Eligible organizations get it with or without the terms.

In the Verification Portal, the prompts asked how each organization is used and whether it processes PHI (protected health information). They offered to link just one of the two organizations and gave no explanation about the other. That situation calls for contacting support, so the lead did.

Later, knowing that the company couldn't undo acceptance itself, the lead reviewed what getting access would change, confirmed the program requirements and accepted. The Claude Console's **Programs** page at platform.claude.com/settings/programs then showed **Configure**, the sign that the company has access.

A company using EFS would add cloud resources at this point. The publisher, using only Enterprise Data Controls, needed no storage bucket of its own.